**Who signs the client assertion in Claude Platform OAuth, and whose keys verify it?**

Your identity provider signs it. The client assertion is the JWT that authenticates your app to `auth.claude.com`, and Claude Platform OAuth (beta) handles it with a variation of the `private_key_jwt` method from RFC 7523. In this variation, the identity provider both issues and signs the JWT, and your app sends it along with its requests.

The `iss` claim therefore holds your identity provider's issuer. To verify the assertion, `auth.claude.com` checks it against the keys registered for that issuer and against your app's settings, including the app's configured audience, which is the value that `aud` must hold.